The founder of a four-person bookkeeping firm keeps thinking that the business needs someone whose whole job is winning customers through paid search ads. While browsing the Claude marketplace, he asks what role one of the advertising plugins is meant to fill.

The listing for Adspirer Search Ads answers in terms of a job title. It describes the product as "an AI performance marketer for search engine marketing (SEM) that works like a member of your team." SEM refers to advertising on search engines, here Google Ads and Microsoft Advertising (Bing Ads). The teammate comparison is the listing's own claim, and the listing backs it with duties: researching competitor ads, planning and launching campaigns, running them autonomously, and flagging anything that needs a human call. The founder would still set the strategy and approve the moves.